Knowledge search, troubleshooting, simulations and go-live testing are four parts of the developer lifecycle for someone building an integration with the Airwallex Platform. One listing in the Claude marketplace claims support across all four, starting at search and ending at go-live testing. The listing belongs to Airwallex Developer, a Model Context Protocol (MCP) server that connects Airwallex resources to Claude.